**Ending a Claude plan that was bought on a computer**

To end a Pro, Max, or Ultra subscription that you started at claude.ai or in Claude Desktop (Mac, Windows, or Linux), begin from your logged-in account in a browser or from the desktop app. Your initials or name appear in the lower left corner, and clicking there opens a menu containing "Settings." The "Cancel" button is under Settings > Billing. Subscriptions started in Claude for iOS or Claude for Android use different steps.